An agent definition in Claude Code can open the session with a message of its own when `--agent` or the `agent` setting makes it the main session agent. That first user turn is submitted automatically, any commands and skills it contains are processed, and it is placed ahead of whatever prompt the user supplies. The text comes from the `initialPrompt` field in the subagent file's frontmatter. For subagents loaded from a plugin, Claude Code disregards this field.